**`inferenceBedrockAwsDir` in Code sessions over SSH**

`inferenceBedrockAwsDir`, the AWS config directory key of Claude Desktop on 3P (third-party inference), also decides where Code sessions over SSH find AWS files. They read the same folder under the user's home folder on the host. If the folder is not inside the home folder on the local computer, the sessions need a launcher. When `inferenceBedrockProfile` is unset, the `default` profile is used, but never from `~/.aws`; a launcher is needed in that case too. The Bedrock Mantle provider ignores `inferenceBedrockAwsDir`.